Logs from a Claude API integration sometimes show reasoning entries with no words in them, even when `display` is set to `"summarized"`. That outcome is possible under any `display` value, and a signature on the entry keeps it valid. Adding a placeholder such as a note for later has no effect, since the API disregards inserted text. Such an entry is a `thinking` block with an empty `thinking` string; when it comes from `display: "omitted"`, it is still not a `redacted_thinking` block.